Before a retail chain lets staff reach Workday from within Claude, its in-house lawyer needs to know which contracts govern that use, so she can add them to her review file.

For Sana from Workday, the connector listed in the Claude marketplace, two documents are named. Use of the connector is subject to the customer's Universal Main Subscription Agreement, abbreviated UMSA, and to the End-User License Agreement, published at https://www.workday.com/en-us/legal/end-user-agreement.html. The lawyer's task is therefore to pull her company's own UMSA from its records and to read the End-User License Agreement at that Workday address. Both apply to the chain's use of the connector.